Organization switching is not supported in the Claude Console when you use Claude Platform on AWS, the Anthropic-operated offering that you access through an AWS account. The Console is scoped to the organization you signed in to. Reaching a different organization takes two steps: sign out, then reauthenticate through the AWS Console with the IAM role for that organization's AWS account.